**Fields of a `tool_result` block**

A `tool_result` block in the Claude Messages API delivers one tool's output back to Claude. Its `"type"` is the string `"tool_result"`. Its `"tool_use_id"` repeats the `id` of the `tool_use` block, the request from Claude that it answers. Its `"content"` holds what the tool produced. With the Anthropic Python SDK, where `tool_call` is a `tool_use` block taken from `response.content`:

```python
{
    "type": "tool_result",
    "tool_use_id": tool_call.id,
    "content": "The time in San Francisco, CA is 12:32 PM.",
}
```